A CMEK key (customer-managed encryption key) is the key you provide so that Anthropic's data keys, which encrypt your stored data, are wrapped under something you control. Its location is fixed: it stays inside your key management service (KMS) and never leaves. Anthropic does not hold a copy. When a data key must be wrapped or unwrapped, Anthropic asks your KMS to do it.